**Staying under 32 MB during repeated zooms**

Requests to the Claude API are limited to 32 MB. In a tool loop that magnifies parts of an image, every returned crop stays in the conversation, so the payload grows with each call. When the crops fill the model's whole image budget and show a detailed chart, a handful of them in PNG form can be enough to cross that limit. That risk explains the format choice in the Claude Cookbook zoom tool, which sends zoomed crops back as JPEG.